**Using a draft-07 schema with MCP**

A schema written for JSON Schema draft-07 would be read as 2020-12 by a Model Context Protocol (MCP) 2026-07-28 implementation unless it states its dialect explicitly. The declaration sits at the top level, next to `"type"`, `"properties"` and `"required"`:

```json
{
  "$schema": "http://json-schema.org/draft-07/schema#",
  "type": "object",
  "properties": {
    "name": { "type": "string" }
  },
  "required": ["name"]
}
```

Support for draft-07 is not guaranteed, since implementations are obliged to handle only 2020-12 and must report an unsupported dialect with an error. The optional field that selects a different dialect is `$schema`.